Priya leads a small team of mobile developers, and she had fallen behind on recent changes to the coding tool that they use. Before their next planning meeting she wanted a quick overview that would fit into a lunch break.

The session "What's new in Claude Code", from the Code w/ Claude 2026 event, matches that need. It was a twenty-minute summary of what was new in Claude Code, and it covered three things: what shipped, why it was built, and how to get started. That gives Priya the list of releases, the reasons behind them, and a starting point for her team.

A recording of the session is available. To see it, she can open https://claude.com/code-with-claude/session/ldn-whats-new-in-claude-code and choose "Watch recording".